**Computer use agents: check the platform first**

Start with where the agent runs. On Amazon Bedrock, Claude Fable 5.2 doesn't reject the `computer_20251124` tool. On any other platform, a request declaring that tool comes back as a 400 error, and the agent needs two pieces of work: a new declaration and an updated agent loop. This holds equally for a move from Claude Mythos 5 to Claude Mythos 5.2. The declaration to adopt is the computer use toolset, `computer_toolset_20260801`.